`user_location` is an optional object on the `web_search_20250305` tool in the Claude Messages API. It describes where the user is so that search results are more relevant. The object has `type: "approximate"` and four optional strings. `city`, `region` and `timezone` each run from 1 to 255 characters, with `timezone` given as an IANA timezone. `country` is a two-letter ISO country code and must be exactly 2 characters long.

```json
{
  "type": "web_search_20250305",
  "name": "web_search",
  "user_location": {
    "type": "approximate",
    "city": "Toronto",
    "region": "Ontario",
    "country": "CA",
    "timezone": "America/Toronto"
  }
}
```